Opting in on each request, with a `compact_20260112` edit and the `compact-2026-01-12` beta header, is the listed way to get token-triggered summaries on either Microsoft Foundry variant (hosted on Anthropic or hosted on Azure) and on Claude Models on Google Cloud (Google managed). The always-on form in Managed Agents is not listed for them. Threshold compaction on those platforms is a beta of the Messages API only.